Wen builds an editor that ships its own Claude Code add-ons, and the folder holding them can move when the editor updates. She needs Claude Code to find the current location without users fixing a path or restarting.

Claude Code 2.1.229 added `command` sources for plugin marketplaces. With this kind of source, a local command prints the plugin directory; the changelog gives an IDE as an example of such a command. The directory is re-resolved each session, and the result is applied without a restart, so a changed location is picked up when it is next resolved.

One option controls how the directory is used:

```
mode: "link"
```

With `mode: "link"`, Claude Code uses the printed directory in place, which fits Wen's case, where the editor already holds the files.